**How to move a Rust request onto server-side refusal fallbacks**

Suppose a program already calls `claude-opus-5-6` through the stable Messages client of the Claude API Rust SDK (the beta `anthropic` crate), and refused requests should now go to a fallback model. The Rust SDK has no refusal fallback middleware, so the route is the server-side `fallbacks` field, which is a beta feature. On a platform that lacks it, the program has to retry on the fallback model itself.

1. **Swap the imports.** Beta calls take the types in `anthropic::types::beta::messages`. Most carry a `Beta` prefix, so `MessageParam` becomes `BetaMessageParam`. `MessageCreateParams` keeps its name, which makes it easy to miss: its import must move from `types::messages` to `types::beta::messages`.
2. **Name the beta.** Add `.add_beta("server-side-fallback-2026-07-01")`. Calling `.fallbacks(...)` alone does not send the header.
3. **Set the field** with `.fallbacks(BetaFallbacksParam::Default)`.
4. **Change the client path** from `client.messages()` to `client.beta().messages()`.

```rust
use anthropic::types::beta::messages::{BetaFallbacksParam, BetaMessageParam, MessageCreateParams};

let params = MessageCreateParams::new(
    "claude-opus-5-6",
    [BetaMessageParam::user("Suggest a name for a bakery.")],
    16000,
)
.add_beta("server-side-fallback-2026-07-01")
.fallbacks(BetaFallbacksParam::Default);
let message = client.beta().messages().create(params).await?;
```

5. **Clean the reply before reusing it.** Look in `message.content` for a block where `block.kind() == "fallback"`. Any thinking or tool calls ahead of that block were produced by the model that refused. Delete them before calling `tool_uses()` or passing the message to `add_message()`. The `fallback` block itself stays in the content.